**Q: Every PR is waiting longer than usual, and jobs are also waiting longer for runners. My hunch is that this is a capacity problem and I should leave the merge queue settings alone. Agree?**

Your hunch matches the fictional example merge-queue reference in Anthropic's On-Call Kit (anthropics/oncall-kit). Its correlation table has a row for wait time elevated across the board combined with elevated runner queue age. That pairing usually means capacity and not the queue itself. The reference says to route the problem to runner-infra, load `runner-infra.md`, and not tune the queue. The row says "usually," and its provenance note records the pattern as seen 2×, in the fictional incidents INC-109 and INC-121.